**Is it correct that Smart chat and Smart summaries in Asana AI are separate features with different jobs?**

Correct. Anthropic's customer story on Asana lists them as two distinct Asana AI features, both powered by Claude. Smart chat surfaces insights and recommendations across work and tools so that teams can action work faster. Smart summaries helps users keep up with tasks, projects or portfolios, and it gives them proactive insights to stay updated on their most important initiatives. Smart chat is therefore described in terms of acting on work sooner, while Smart summaries is described in terms of staying current on it.